What Claude Tag does in a channel shared across Enterprise Grid workspaces can differ from what the API reports. Claude might go by the organization's Slack defaults alone, and that isn't visible in any response. A read with inherited values still reports the `true` stored for the channel under another Grid workspace, provided the channel and its own workspace set nothing. In the Claude Tag API (beta, Claude Enterprise only), the field affected is `enabled`, which says whether Claude is on, as returned by a `GET` with `include_inherited` set to `true`.